The `.claude/skills` directory of a repository attached to a self-hosted Claude Managed Agents session holds skills that can instruct the agent. Anyone able to commit to the repository can use them for that, so check who has commit access before attaching it. Setting `git.repository_skills` to `false` has a narrow effect: the server stops pointing agents to those skills, but agents remain able to read them.